A server certificate for an MCP tunnel has to carry `*.<tunnel-domain>` in its subject alternative name (SAN), with the tunnel's own domain filled in. Operators meet this requirement directly when they generate the certificate themselves for a manual install of Anthropic's Helm chart, version 2.1.0; the feature is a Claude Platform research preview. The certificate does not secure the proxy's listener itself, which is plain WebSocket. It serves the TLS carried within that WebSocket stream, known as inner TLS.